If a backend is written in Ruby, Go, TypeScript, or Python, it can reach Claude on Google Cloud's Vertex AI through an official SDK from Anthropic, because Anthropic supplies one for each of those four languages. The server uses that library to pass the user's message to Vertex AI. Google's official Vertex SDKs and plain HTTP requests are the alternatives to an Anthropic SDK.